An inventory of what Claude can use in Slack may include each Bundle's ID, display name, description, and instructions, all of which a list request returns. It cannot include the secrets for outside services. A Bundle, Claude Tag's named set of access, may contain credentials, and the secret of a credential is absent from the response of every endpoint. This holds throughout the Claude Tag API, a beta open to Claude Enterprise organizations only.